Every 30 seconds during a non-streaming fallback request, Claude Code 2.1.285 sends a `ping` stream event to improve SDK liveness. This happens only when partial messages are turned on, and it applies to gateways, Claude Platform on AWS and the Anthropic API. If the fallback request times out, the number of re-sends can be limited with an environment variable from that same release, `CLAUDE_CODE_NONSTREAMING_TIMEOUT_RETRIES`.